**Q: Why a fresh folder for the second install? I'd rather keep everything for our Claude Enterprise MCP tunnel in one place while I change the certificate option.**

A new directory keeps the first install's files from being overwritten. The first install is normally still connected and able to receive requests while you build the second, and you later remove it using its own name and directory.

Give the second install a different install name too. Use that name in each step and command for the second install, in place of `mcp-tunnel` where commands show it. In practice you track two pairs during the change: the first install's name and directory, and the second install's name and directory.